**Dropping one package's instructions from Claude Code sessions**

To keep all CLAUDE.md and rules files under `packages/web/` out of Claude Code's context while the root CLAUDE.md and your own packages still load normally, use the glob `**/packages/web/**`. The leading `**/` is there because patterns are compared with absolute file paths, and that prefix lets a relative-style pattern match at any position in the tree. The pattern goes in the `claudeMdExcludes` array of a settings file:

```json
{"claudeMdExcludes": ["**/packages/web/**"]}
```